A stream parser that builds content only from `content_block_delta` events would have missed the search results in an example Claude Messages API web search response from `claude-opus-5-6`. The block at index 2 produced no deltas at all. It opened with its `content` array filled in and was closed by the very next event, `content_block_stop`. To capture those results, the parser reads the `content_block` object of the `content_block_start` event whose block type is `web_search_tool_result`.